**Two status line runs for one turn, and a cost that lags**

A session cost shown in the status line of Claude Desktop on third-party (3P) can stay at its earlier value just after Claude stops answering and catch up seconds later. The app runs the status line program once when Claude finishes, possibly with a `cost` that omits the latest turn, and again when the turn is closed. A Stop hook that runs in between is one cause of the gap. The event that closes the turn and adds it to the session cost is the arrival of the turn's result.